**`requires_action`: the stop reason that keeps a Claude Managed Agents loop running**

`requires_action` is the one `stop_reason` on a `session.status_idle` event that does not end a Claude Managed Agents client's event loop. Every other stop reason on that event is a signal to break, and so is a `session.status_terminated` event. Breaking does not always mean the session (one agent run) is finished: `budget_reached` ends the loop although it is not terminal. In language-neutral pseudocode:

```text
on session.status_terminated:
    break
on session.status_idle:
    if stop_reason is not requires_action:
        break
```